An editor at a publishing house reports that Claude for Word offered her several options for restructuring a chapter, and that she picked the second one. The support technician rebuilds her session from telemetry and finds her original prompt followed by tool calls, with no trace of the options or her choice.

Nothing is broken in his pipeline. When Claude for M365 sends spans to a custom OpenTelemetry collector, the rebuilt session covers each turn's prompt on `agent.query` and the tool calls that have `agent.tool_execution` spans. It leaves out the clarifying questions that Claude asks the user with answer choices, and it leaves out the user's answers to them too.

This collector feature serves Claude Enterprise organizations and direct-provider deployments. To learn which option was selected, the technician has to ask the editor, since the spans do not record it.